Until a developer deletes it, the record of an agent's past work in Claude Managed Agents stays stored. That persistence comes from the nature of the resource holding it: the session, which is stateful. The dreams feature, a research preview in which Claude reviews such session transcripts to curate an agent's memory, is not eligible for zero data retention (ZDR) except for self-hosted Managed Agents under Legacy ZDR. The endpoints this covers are `/v1/environments`, `/v1/sessions` and `/v1/agents`.